**Prompt-based Bash permissions when leaving plan mode**

In Claude Code versions before v2.1.205, the call that exited plan mode could request prompt-based Bash permissions for carrying out the plan. It did so with an array of entries, each shaped like this:

```typescript
{ tool: "Bash"; prompt: string }
```

That array is the `allowedPrompts` field of the `ExitPlanMode` tool input in the TypeScript Agent SDK. It now has no effect: it is deprecated, and Claude Code ignores its contents. An existing caller or transcript that includes it still passes validation.